A tutoring company's lesson-planning app isn't needed over the summer break, and the owner wants it to make no Claude requests on the company's account without disconnecting it.

The app is connected through linked billing, the beta feature that bills a Claude Console organization directly for Claude usage in a third-party app. Setting the app's monthly limit to $0 on the Linked platforms page refuses every request from it.

Any other limit is a whole-dollar amount in US dollars, starting from $1. Limits are optional, with one exception: an app in testing needs a limit of $50 or less.

In the autumn the owner can raise the limit to, say, $75. If the app reaches that amount, its requests are refused until she raises the limit or the month resets on the 1st (UTC).